"We have an API key, so what else do we need to build?" asks the technical founder of a translation agency that wants Claude to move files between a desktop editor and a client's website.

The computer use tool (`computer_toolset_20260801`) gives Claude screenshot, mouse and keyboard actions, but it requires a sandboxed computing environment where Claude can safely interact with applications and the web. The agency's application runs every call there. The environment has five parts:

1. A virtual display that renders the desktop Claude sees in screenshots.
2. A desktop environment that supplies a consistent graphical interface.
3. Applications Claude can use, such as a browser or an office suite.
4. Tool implementations, the code that turns Claude's requests into real operations.
5. An agent loop, the program that carries actions to the environment and results back to Claude.

The tool isn't currently available in Claude Managed Agents.